**Q: Before I add the STAAD.Pro plugin to Claude, whose terms am I agreeing to for that connector?**

Your use of the OpenSTAAD MCP Server connector is subject to the Bentley Systems Terms of Use. Bentley Systems Inc. makes the plugin, which is the MCP server that lets Claude work with STAAD.Pro models via the OpenSTAAD API. Its Claude marketplace listing states the condition directly: "Your use of this connector is subject to the Bentley Systems Terms of Use," and it links to the document on Bentley's site at www.bentley.com/legal/web-properties-terms-of-use.